Deciding where the shared part of a prompt ends had become a chore for Omar, who writes a documentation-review server on the Model Context Protocol (MCP). He wished he could simply label a prompt and let the system reuse it when his server samples the client's model.

An idea of that shape appears in SEP-1577, Sampling With Tools, created 2025-09-30, as an out-of-scope follow-up: a whole-prompt or prompt-prefix cache identified by an explicit key, as in the OpenAI API. The SEP saw it as simpler for users, because nobody has to work out where the shared prefix stops, and as implicitly supporting cache updates. On the downside, it might be harder to implement and less efficient in storage. Since the SEP only floated it, Omar will find no cache key among what SEP-1577 added to `sampling/createMessage`.